Your app's domain, as Sign in with Claude (beta) defines it, comes from the homepage set for the OAuth app in the Claude Console. It's the homepage's hostname with any leading `www.` left off. For the homepage `https://www.example.com`, the domain is `example.com`. This is the domain whose control you prove, with a DNS TXT record, when you publish the app.